`claude-plugins-official`, Claude Code's official plugin marketplace, lists mostly plugins written by partners and other authors rather than by Anthropic. Tool vendors, for example, publish plugins that connect Claude Code to their services. Anthropic maintains a smaller set of its own, such as `commit-commands`, `code-review`, `feature-dev`, and the language server plugins. The catalog changes often.